**Textbook passage: how a Kubernetes identity becomes Tunnels API access**

MCP tunnels on Claude Platform (research preview) can be installed on Kubernetes with Anthropic's Helm chart. On the recommended path, programmatic access, the chart's setup component authenticates to the Tunnels API through Workload Identity Federation (WIF). It takes the cluster's projected ServiceAccount token and exchanges it through a federation rule. The work therefore begins with registering the cluster's OIDC issuer and creating that rule. The rule's ID (`fdrl_...`) later goes into `values.yaml` as `api.wif.federationRuleId`, next to the organization ID in `api.wif.organizationId`.

Three fields define the rule. For release `mcp-tunnel` in namespace `mcp-tunnel`, they are:

- **Subject:** `system:serviceaccount:mcp-tunnel:mcp-tunnel-setup`
- **Audience:** `api.anthropic.com`
- **Scope:** `workspace:manage_tunnels`

The subject names the setup component's own ServiceAccount. That name follows Helm's `fullname` convention, so for any other release name, confirm it before creating the rule:

```bash
helm template <release> ... | grep -A2 'kind: ServiceAccount'
```

The audience has to match byte for byte on both sides. The chart defaults to `api.anthropic.com` with no scheme, while the federation-rule form in the Claude Console suggests `https://api.anthropic.com`. A rule that keeps the suggestion fails to authenticate a chart that keeps the default. Either side can change: enter `api.anthropic.com` in the rule, or set `api.wif.audience` to `https://api.anthropic.com` in `values.yaml`.

A second ServiceAccount, also derived from `fullname`, belongs to the daily CronJob that renews the server certificate. It stays outside the federation rule because it never calls the Tunnels API. Renewal happens locally, when needed, using only the Kubernetes RBAC that the chart grants.